**`data` and `next_page` in List Plugin Versions**

The List Plugin Versions endpoint of Anthropic's Plugins API (Claude Enterprise organizations only) returns two fields. `data` is an array of `BetaPluginVersion` objects. `next_page` is a string or null, and it holds the token for the following page. Sending that token as the optional `page` query parameter, whose maximum length is 2048, retrieves the next page:

```
GET /v1/organizations/plugins/{plugin_id}/versions?page=page_MjAyNi0wOS0xNlQxNDowNTowOVo
```